**How much organization admin work can an org-scoped service account key do through Terraform?**

A limited amount. With the Anthropic Terraform provider on the Claude API, a personal or service account key scoped to the organization can manage workspaces, provided its user or service account holds the admin organization role. For changes to workspace members, external keys or OpenTelemetry destinations, give the provider block a credential with the `org:admin` scope instead.

Telemetry deserves particular care. Suppose an apply replaces the credentials of an OpenTelemetry destination and the API refuses your key. The destination goes on using its old credentials, and its exports stop once your observability platform revokes them.